**When is a second environment worth creating in Claude Managed Agents? I'd understood it as one per organization.**

You can create several, and the usual reason is that use cases call for different container setups. An environment is a reusable configuration template for containers in Anthropic's infrastructure, so each template can be shaped around one kind of work. A typical split is a data visualization environment and a web development environment, each with its own package set. Every session requires an `environment_id`, and that ID selects the template it uses.

One condition applies to each environment separately: under `limited` networking, `packages` requires `allow_package_managers: true`, and the request fails with a 400 without it.